Some applications know what a turn is for before calling the Claude API, for instance because the user pressed a "fix typos" button or a "debug this failure" button. That task type is enough to mark the turn as routine or hard. Without it, a classifier can do the sorting, but its wait and its mistakes have to be counted in the outcome. One of these deciders is needed to use per-message effort, which raises effort only on the hard turns.